Some simulations called by a brewery's recipe-scaling agent run for eight minutes, and the developer wants to forecast spending from Anthropic's elapsed-time cost figures for Claude Opus 5.5. Those figures rest on specific billing assumptions.

They count model tokens only, at public list prices, and the test harness's tools add no charges. Prompt caching is billed as for a customer who sets a cache breakpoint at the end of each request and uses the 5-minute cache lifetime. Each request then reads the previous request's prompt from the cache and writes the rest.

Two cases write the whole prompt: an attempt's first request, and any request that starts more than 5 minutes after the one before it. Under that accounting, every eight-minute simulation leads to a full write on the next request. The brewery's forecast should count those gaps and add whatever its own tools cost.